SEP-1865, the MCP Apps proposal created on 2025-11-21, listed four problems that arose without a formal user interface standard for the Model Context Protocol. Servers could not reliably expect UI support via MCP. Each host might implement slightly different behaviors. Security and auditability patterns were inconsistent. Developers also had to maintain separate implementations or adapters for different hosts, for example MCP-UI versus OpenAI's Apps SDK.